**Large system prompts on Claude Code self-hosted runners**

A large system prompt could once make the launch fail on a self-hosted runner, because it was handed to Claude Code as command-line text. From version 2.1.281, released on September 23, 2026, runners deliver system prompts as private files. The change requires a migration for any wrapper or `command` hook that adds its own prompt flag: replace `--system-prompt` with `--system-prompt-file`, and replace `--append-system-prompt` with `--append-system-prompt-file`.